**Q: Several tools are registered in my Go service. Once a Claude response asks for one, what are the steps from that request to a result I can send back?**

With the Anthropic Go SDK, the request arrives as an `anthropic.ToolUseBlock`. Switch on its name, decode the raw JSON from `variant.JSON.Input.Raw()` into a struct, run your function, marshal the response, and wrap it using the block's ID:

```go
for _, block := range message.Content {
	switch variant := block.AsAny().(type) {
	case anthropic.ToolUseBlock:
		var response interface{}
		switch block.Name {
		case "get_coordinates":
			var input struct {
				Location string `json:"location"`
			}
			err := json.Unmarshal([]byte(variant.JSON.Input.Raw()), &input)
			if err != nil {
				panic(err)
			}
			response = GetCoordinates(input.Location) // your own function
		}

		b, err := json.Marshal(response)
		if err != nil {
			panic(err)
		}
		toolResults = append(toolResults, anthropic.NewToolResultBlock(block.ID, string(b), false))
	}
}
```

Add one `case` per tool name. `toolResults` is a `[]anthropic.ContentBlockParamUnion`.